**Design note: showing progress while Claude Sonnet 5.6 thinks**

*Context.* Our chat interface streams responses from the Claude API. While the model reasons, we display the thinking summary, an account of that reasoning, as it comes in. We are moving from Claude Sonnet 5.5 to Claude Sonnet 5.6.

*Problem.* Claude Sonnet 5.6 delivers thinking summaries only after the reasoning is over, and Claude Opus 5.6 has the same timing. A panel fed by live summaries would have nothing to show during the reasoning itself. Turning thinking off is not a way around this, since thinking is always on for Claude Sonnet 5.6.

*Option A: our own indicator.* We keep the summaries and draw a separate progress indicator until they arrive.

*Option B: thinking titles.* These are short status lines that tell users what Claude is working on while it thinks. The feature is in beta on Claude 4 and later models. It takes a streaming request, the `thinking-display-titles-2026-12-01` beta header, and `thinking.display` set to `"titles"`, as in this fragment of a request body:

```json
{
  "thinking": {
    "display": "titles"
  }
}
```

*Trade-off.* Titles come in place of the thinking summary. Option B gives live status and gives up the summary, while Option A keeps the summary and depends on an indicator that we build.

*Decision.* We adopt titles, because our users want status more than a summary.

*Related setting.* Our requests never set effort, so they ran at the `high` default of Claude Sonnet 5.5. Claude Sonnet 5.6 defaults to `medium`. We will compare several levels in the new interface and then set one explicitly.